**Decision guide: how large should a first life sciences AI program be?**

Anthropic's Enterprise AI Transformation Guide for Life Sciences ties the size of a first program to a score on its Life Sciences AI Adoption Index. The Index rates nine dimensions. Some concern leadership and people: executive commitment, budget and resources, change management and cross-functional collaboration. The others concern systems and controls: data infrastructure, technical capabilities, AI and ML maturity, regulatory and compliance readiness, and validated data and IP governance.

**If the score is 8 to 15 points (building readiness),** delay the launch until executive sponsorship is secured and governance is established. After that, run one or two narrow pilots.

**If the score is 16 to 29 points (moderate readiness),** start three to five strategic pilots, and work on foundational gaps at the same time.

**If the score is 30 to 48 points (high readiness),** launch a comprehensive program with multiple pilots across functions.

Because sponsorship is a precondition in the lowest band, the leadership dimensions merit a careful rating. Two questions help with it.

*Who owns AI?* Where it is seen as an IT or informatics project, executive commitment scores 1–2. An interested C-suite with competing R&D priorities scores 3–4. A CEO championing AI across drug development under a multi-year commitment scores 5–6.

*How is AI funded?* Project-based funding tied to individual studies puts budget and resources at 1–2. An established annual AI budget and a dedicated informatics team put it at 3–4. Secured multi-year investment, with AI embedded in portfolio planning, puts it at 5–6.